**`/resume` search by pull request URL**

The `/resume` command in Claude Code has a search box for finding sessions. Version 2.1.122 (April 28, 2026) taught that box to handle pull request (PR) URLs: pasting one finds the session that created the PR. The lookup was released for four hosts, namely GitHub, GitHub Enterprise, GitLab and Bitbucket.

```
/resume
```